Treat rerunning setup as the moment your own new certificate authority (CA) takes effect on a Claude Enterprise MCP tunnel: the certificate it issues goes into service, and `helm rollback` can't reverse that. Beforehand, `certificates.caSecret` must hold the new CA's Secret name. Argo CD users set `setup.skip: false` for a single full sync and change it back to `true`. Helm users upgrade at the chart version and digest in their records and add `setup.force=true`:

```bash
helm upgrade mcp-tunnel \
  oci://us-docker.pkg.dev/anthropic-public-registry/charts/tunnel:<chart-version>@<chart-digest> \
  -n mcp-tunnel \
  -f values.yaml \
  --set setup.force=true
```